The contracts `verify` skill in anthropics/healthcare says that prose changes to SKILL.md or to `agents/documents-reader-*.md` have no cheap harness. It tells Claude to check internal consistency instead: tool names in the prose must match what the documents server returns from `tools/list`, and any file paths it references must exist. When the edit changes a protocol, Claude is also to drive at least the mechanical tool calls that the prose mandates, exactly as they are written.